For scenarios in forecasting work, Claude users have four tools available from a single marketplace listing. Two start with `get_`, which are `get_forecast_scenarios` and `get_scenario_cdfs`, and the other two are `propose_scenarios` and `add_scenarios`. The listing that names them is Mantic, which can be added to Claude from the Claude marketplace and says that it helps users examine cumulative probability distributions, among other tasks.